**Where an MCP server must publish its metadata**

The well-known address is not always the only place: if an MCP server's `401` includes a `resource_metadata` address, the metadata has to be available there too, and neither location may redirect. This applies to MCP servers called with tokens that a self-hosted Claude Managed Agents deployment obtains through workload authorization grants. The document gives the URL agents call as `resource` and carries the authorization server's issuer URL, exactly, in `authorization_servers`. Its format is RFC 9728.